**Two tickets both get tagged "software bug," yet one needs attention in minutes and the other can wait. Did I design my Claude router wrong by classifying on topic alone?**

The design is incomplete rather than wrong. User intent, meaning what the customer wants, is only one input. Ticket routing and prioritization might also be influenced by these factors:

- Urgency, which separates your two bug tickets
- Customer type
- SLAs (service level agreements)
- Language

Consider criteria like these when building an automated routing system with Claude. Claude can classify support tickets by intent, urgency, and other criteria. To learn which factors apply to you, find out how your support team currently prioritizes tickets and which criteria determine the SLA that applies.